After installing the Zoom plugin for Claude, a freelance C++ programmer looks for a command he can type to open the Windows guidance directly. He wonders which phrases are tied to it.

The zoom-meeting-sdk-windows skill, in the Zoom plugin of Anthropic's knowledge-work-plugins repository, is marked as not user-invocable. Its front matter, the header block at the top of `SKILL.md`, lists five trigger phrases:

```yaml
user-invocable: false
triggers:
  - "meeting sdk windows"
  - "windows meeting sdk"
  - "windows meeting bot"
  - "c++ meeting sdk windows"
  - "custom ui meeting windows"
```

The phrases cover the SDK itself, bots, C++ work and custom interfaces on Windows. If he wants something to type, the plugin's README lists explicit slash workflows, such as `/start`, `/build-zoom-meeting-app` and `/build-zoom-bot`.